Stopping a background session and deleting it share one key in Claude Code agent view: the first press of `Ctrl+X` stops the selected session, and pressing it again inside a two-second window removes it. Tidying the list without ending anything uses other keys. Giving a row a new name is `Ctrl+R`, moving it up or down is `Shift+↑` or `Shift+↓`, and pinning or unpinning it is `Ctrl+T`. To view sessions grouped by directory rather than by state, or to go back, press `Ctrl+S`. Agent view opens with `claude agents` and is a research preview.